**Q: I'm profiling slow turns in the TypeScript Agent SDK. Can I see how long passes before the request even goes out to the API?**

Yes, through `time_to_request_ms` on the `SDKResultMessage`, which is the final message with `type: "result"`. It reports the milliseconds from the start of the turn until Claude Code sends the API request.

Two conditions apply. The field is present on the success arm only, so look for it on results with `subtype: "success"` and not on error subtypes such as `"error_max_turns"`. It also requires Claude Code v2.1.162 or later. The SDK bundles a Claude Code binary and tracks its version, so use the SDK release with the same patch number or a later one.

```typescript
if (message.type === "result" && message.subtype === "success") {
  console.log("before request:", message.time_to_request_ms);
}
```